Non-developers at Thomson Reuters could go further into automation and light prototyping, working from their everyday documents and data, according to CTO Joel Hron. Heavy use by product, operations and business teams predated this and came from Claude Enterprise. What extended it, Hron told Anthropic, was the structured workflow capability of Cowork, Anthropic's agentic product. He qualified the claim: "We are still in pilot mode, but the early signals are strong."